The `message_start` event fires once, at the beginning of a Claude API stream, and contains message metadata. In raw Server-Sent Events (SSE) form its JSON has a nested `message` object. That object holds the message's `id`, which starts with the prefix `msg_`, and `"type":"message"`.

```
event: message_start
data: {"type":"message_start","message":{"id":"msg_...","type":"message",...}}
```

Two `type` values appear here: `message_start` for the event and `message` for the object inside it. The dots stand for abbreviated content.